# Choosing between `timeout` and `streamIdleTimeout` in the Anthropic TypeScript SDK

The Anthropic TypeScript SDK (`@anthropic-ai/sdk`) has two time limits. Both take milliseconds, and both can be set on the client or on a single request.

**To cap a non-streaming call, use `timeout`.** The default is 10 minutes per attempt. Since the API sends headers only once the response is complete, the limit spans all the time Claude spends responding, and reading the body counts too. Write `new Anthropic({ timeout: 60 * 1000 })` for every request, or `client.messages.create(params, { timeout: 120 * 1000 })` for one, where `params` is the request body.

**To cap the wait for a stream or file download to begin, also use `timeout`.** In these cases it stops counting when response headers arrive. A stream that is already under way is not ended by it.

**To change how long a running stream may stay silent, use `streamIdleTimeout`.** By default, 5 minutes without data makes a started stream fail. A value of `null` removes that limit.

**To allow more than 5 silent minutes on Node.js, raise a second limit.** Node's `fetch` enforces its own 5-minute limit, which an undici version 7 `Agent` passed as the dispatcher lifts:

```typescript
import { Agent } from "undici"; // version 7

const client = new Anthropic({
  streamIdleTimeout: 15 * 60 * 1000,
  fetchOptions: { dispatcher: new Agent({ bodyTimeout: 15 * 60 * 1000 }) }
});
```

One side effect deserves attention before you set `timeout`. The SDK normally checks non-streaming requests and refuses those it estimates will take too long. Supplying a `timeout` switches that check off.